An engineer at a game studio hands off a job that touches hundreds of files. He worries that once the job lands with a single worker, it will crawl through them one at a time however much parallel work is happening elsewhere.

In the redesigned Claude projects that Anthropic launched in beta in Claude Code on September 17, 2026, delegation does not have to stop at one level. A project's coordinator directs threads, the sessions that do the work, and each thread can further split its delegated work into pieces. It does this using subagents, loops and workflows, and it does so when needed. Anthropic's stated purpose for this extra layer is that large assignments finish faster, which is the concern the engineer raised.